Midway through connecting a gym's class booking system to Claude, Elias hits detailed questions. How should sign-in proceed? What is an embedded control allowed to do inside its frame? What fields does the package description need, and how can the server be made harder to attack?

The skills in the MCP Server Dev plugin, listed in the Claude plugin marketplace, include reference files on these topics for people building MCP (Model Context Protocol) servers. The files cover auth flows, widget templates, iframe sandbox constraints, manifest schemas, and security hardening guidelines. The sandbox constraints matter because `build-mcp-app` renders its widgets in chat via sandboxed iframes. The references come with the plugin's three skills, `build-mcp-server`, `build-mcp-app` and `build-mcpb`, so Elias has them alongside the skills he is using for the booking project.